**I heard the single agent loop kit goes with one of the articles on claude.com. Is that right?**

That's right. Anthropic's single agent loop kit (GitHub repository anthropics/single-agent-loop-kit) is the companion to the claude.com article "Building agents: When to fold subagents into your main agent loop." The article is at https://claude.com/resources/articles/building-agents-when-to-fold-subagents-into-your-main-agent-loop. The kit itself is a starter kit for taking a system with a router or orchestrator and specialist subagents toward a single agent loop that loads skills and tools on demand. Folding, the word in the article's title, is also a stage in the kit, where a subagent becomes a skill and tools in the main agent.